Several questions need a human answer before `ONCALL.md` is complete in an On-Call Kit setup: what thresholds trigger a page, who owns a disputed route, where deploy windows come from, and whether the read-only guarantee holds. The made-up web-shop team in Anthropic's example accepted or adjusted mined threshold suggestions, sided with the people who really respond on routing, tied deploy windows to the release channel and confirmed read-only. The kit calls this step Phase 2, Interview.